The Component View of the Zoom Meeting SDK Web needs its container element to be ready when `client.init()` receives it as `zoomAppRoot`. In React, that means putting a ref on the div and initializing from `useEffect` after `containerRef.current` has a value. A `document.getElementById()` lookup might yield null, which the Zoom plugin's common-issues guide (anthropics/knowledge-work-plugins) links to the error "Cannot read property of null".

```javascript
// WRONG
await client.init({
  zoomAppRoot: document.getElementById('meeting'), // Might be null
});

// CORRECT (React)
const containerRef = useRef<HTMLDivElement>(null);

useEffect(() => {
  if (containerRef.current) {
    client.init({ zoomAppRoot: containerRef.current });
  }
}, []);

return <div ref={containerRef} />;
```